**What carries over when you swap one Claude model for another**

A team that changes a single model string often assumes that its other numbers survive. Among Claude Haiku 5.5, Claude Sonnet 5.6, Claude Opus 5.6, and Claude Fable 5.2, some do and several don't.

**Carries over: size limits.** All four provide 1M tokens of context and 128K max output.

**Changes: base price.** Per million input / output tokens, Claude Fable 5.2 costs $8 / $40, Claude Opus 5.6 $4 / $20, Claude Sonnet 5.6 $2 / $10, and Claude Haiku 5.5 from $0.10 / $0.50.

**Changes: the cache read ratio.** A cache read is the charge for prompt tokens served from the prompt cache. Claude Haiku 5.5 bills it at 10% of base input, which is $0.01 per million tokens for prompts up to 100,000 tokens and $0.05 beyond. The share drops to 5% on Claude Sonnet 5.6, Claude Sonnet 5.5, Claude Opus 5.6, and Claude Opus 5.5, and to 2.5% on Claude Fable 5.2, Claude Fable 5.1, Claude Mythos 5.2, and Claude Mythos 5.1.

**Changes for one model: default effort.** On the Claude API, the effort parameter that steers thinking starts at `high` for Claude Fable 5.2 and at `medium` for the other three. Adaptive thinking is always on for Claude Fable 5.2, Claude Opus 5.6, and Claude Sonnet 5.6. Models lacking a default value don't support effort.

**Changes when coming from older models: words per token.** Before the tokenizer introduced with Claude Opus 4.7, 1M tokens held about 750k words; on it, roughly 555k words or 2.5M Unicode characters. The familiar figure for 200k tokens is roughly 150k words.